**Q: When Claude gives me a conclusion from Rippit data, can I check where it came from? My team won't accept a summary without evidence.**

You can trace it. In Rippit, the data platform plugin on the Claude marketplace, each finding links back to the rows that support it. Because of that link, Claude can quote the exact ticket, call or document involved. Rippit's listing also says Claude can read full conversations in order to pull the verbatim quotes, meaning the original word-for-word text, behind a finding. Suppose an analysis of support tickets ranks a product issue near the top. Claude can go from that ranking to the underlying tickets and show what was actually written in them.